The eval-audit-and-sweep skill's `audit.md`, in Anthropic's cwc-workshops GitHub repository, gives Claude several rules for reporting an eval audit. Claude should point at the actual file, function, task ID or transcript line. It should say plainly when part of the eval is in good shape instead of manufacturing a concern, and limit the report to the handful of findings that matter most. When a finding is a small code change, such as pinning a seed, adding a status field, normalising a string before comparison or logging the usage block, Claude offers to make the change.